A cron job at a podcast network has retried the same Claude project removal every ten minutes since Friday, receiving the same refusal each time. Its author assumed the problem would clear by itself.

It will not. When the Claude Compliance API's `DELETE /v1/compliance/apps/projects/{project_id}` returns the 409 about "sessions attached to it that this API cannot delete" (new projects experience), retries repeat that response until the cause is removed. If a thread is connected to the owner's computer, the owner can disconnect the computer from the thread in Claude, resolve the thread, or delete it; the job can then resend the delete. In most cases the owner can alternatively delete the project in Claude, though that can also leave some sessions behind. If neither route works, contact your Anthropic representative and quote the `request-id` response header.